Omar has proven that his customer onboarding team is stretched, but the executive committee wants options and consequences rather than a complaint.

The last two sections of the output template in the capacity-plan skill, part of Anthropic's Operations plugin, give him that. Recommendations are framed as hire, contract, reprioritize or delay, followed by a specific action. The Scenarios table then sets three paths side by side with their outcomes:

```markdown
| Scenario | Outcome |
|---|---|
| Do nothing | [What happens] |
| Hire [X] | [What changes] |
| Deprioritize [Y] | [What frees up] |
```

By running `/capacity-plan` for the onboarding team, Omar can show the committee what happens if nothing changes, what changes with new hires, and what frees up if a piece of work is deprioritized.